A design instructor keeps his students' practice apps sorted into folders. At the end of term he wants to change how visible one standout app is, and he is also thinking about changing the setting for a whole folder. He asks whether both levels can be handled through Claude.

His apps are Lovable projects, and the Lovable MCP Server, the connector listed as Lovable in the Claude marketplace, provides two visibility tools:

```
set_project_visibility
set_folder_visibility
```

The first, `set_project_visibility`, is named for a project, which matches the standout app. The second, `set_folder_visibility`, is named for a folder, which matches his other case. They are the only two of the server's 24 tools with "visibility" in the name. The instructor can add the connector with the "Add to Claude" option on its marketplace listing.